**Organization-scoped keys on workspaces, members and destinations**

An organization-scoped personal or service account key manages workspaces through the Anthropic Terraform provider on the Claude API only when its user or service account holds the admin organization role. For changes to workspace members, external keys or OpenTelemetry destinations, give the provider block a credential with `org:admin` in its place. One failure deserves attention: if an apply replaces a destination's credentials and the API refuses the key, the destination retains its previous credentials, and exports end when your observability platform revokes them.